**Admin role, correct scope, correct credential type**

Three mistakes can block the reading of flagged messages through the Safety Cases API on Claude Platform. Sending a Developer API key produces a 404. A token whose user or service account lacks the admin role, or a token without the `flagged_messages:read` scope, is what to suspect after a 403. The credential that avoids all three is an access token for flagged messages with that scope, tied to an account that holds the admin role.